**So grand jury subpoenas and regulator demands get handled differently from ordinary ones at the end of subpoena-triage, correct?**

Correct. At hand-off, the subpoena-triage skill in Anthropic's claude-for-legal repository tells Claude to stop on a grand jury subpoena, flag it for escalation per the plugin's CLAUDE.md and not proceed with standard triage. For a civil investigative demand (CID), Claude is to flag that regulator-specific norms apply and recommend outside regulatory counsel.

In other cases the skill has Claude offer to create a matter. The answer is usually yes, the skill says, because subpoenas are almost always material enough to track. If no legal hold has been issued with the subpoena's scope, it hands off immediately to:

```
/legal-hold --issue
```